**Scope accumulation in the MCP step-up authorization flow**

Scope accumulation is the rule for which scopes a Model Context Protocol (MCP) client requests during the step-up authorization flow. As clarified in the 2026-07-28 revision of the MCP specification (SEP-2350), the client requests the union of its previously requested scopes and the newly challenged scopes. Servers are not required to include previously granted scopes in a challenge.